**Q: Who's the Tella connector for Claude aimed at?**

Tella's listing in the Claude marketplace names three groups: founders, educators and teams. It narrows that to people who record often and want to spend less time editing. The exact wording is "Perfect for founders, educators, and teams who record often and want editing to take minutes, not hours." The minutes-versus-hours framing is the listing's own description of what those users want.

Tella is a tool for recording and sharing screen recordings, demos, tutorials and talking-head videos. The connector brings a user's Tella library into Claude so that those videos can be edited and managed in plain language.